How much of a Discord channel's traffic the Claude Code Discord plugin handles is chosen when the channel is added with `/discord:access group add`. To have the bot process all messages there, pass `--no-mention`. To limit triggering to particular members, pass `--allow id1,id2` with their user IDs. Without `--no-mention`, the bot stays quiet unless someone @mentions it or replies to it, which is the behavior of the default setting `requireMention: true`.